To act as a virtual video device in the Zoom Video SDK for Windows, an app needs a sender object and the capabilities that are supported. It gets both in `onInitialize(sender, supportCapList, suggestCap)`: an `IZoomVideoSDKVideoSender*`, a vector of `VideoSourceCapability` values and one suggested capability passed by reference. The list and suggestion appear again in `onPropertyChange(supportCapList, suggestCap)`. The remaining callbacks are `onStartSend()`, `onStopSend()` and `onUninitialized()`. In the partner-built Zoom plugin's reference (anthropics/knowledge-work-plugins), this interface is named `IZoomVideoSDKVideoSource`.

```cpp
virtual void onInitialize(IZoomVideoSDKVideoSender* sender,
                         IVideoSDKVector<VideoSourceCapability>* supportCapList,
                         VideoSourceCapability& suggestCap) = 0;
```